Forward compatibility is the design rule for code that reads remote (cloud) sessions from the Compliance API, whose session endpoints serve Claude Enterprise organizations only. A handler passes through any `status` or `product_surface` value it does not recognize, and it ignores any field it did not expect. The reason is that new statuses and new product surfaces keep shipping, so the values known when the integration was written are not a closed set.